**Beta MCP extensions**

A Beta extension, in the Model Context Protocol (MCP) lifecycle of SEP-3392 (created 2026-09-25), is one that the Core Maintainers are willing to have implementers try. The aim of the stage is real usage: implementers learn what needs to change, and the design iterates. A Beta extension leaves the stage in one of three ways. It advances to Stable, it advances to Core (the core specification), or it is archived.